In a noisy shared office, a recruiter named Sofia plugs in a headset and wants Claude in Outlook to hear her through it rather than through her laptop. Claude for M365 lets her choose which microphone feeds dictation, its feature for speaking prompts in place of typing. The control is tucked into the chat input. Sofia hovers her pointer over the microphone icon, an arrow appears, and she clicks that arrow to select a different microphone. Clicking the icon itself does something else: it starts listening. The arrow is the way to switch microphones in Claude for Excel, PowerPoint, and Word too. Dictation is offered only in the desktop versions of these applications, and only where the organization uses direct Claude authentication instead of a third-party platform.